**Q: I was reading about the claude-automation-recommender skill in the claude-code-setup plugin. Am I limited to the subagents it lists, or is that list only a starting point?**

It is a starting point. The skill's `subagent-templates.md` reference file describes eight subagents, which are specialized Claude instances with their own context window and tools, and sorts them into three groups:

- **Code Review Agents:** code-reviewer, security-reviewer, test-writer
- **Specialized Agents:** api-documenter, performance-analyzer, ui-reviewer
- **Utility Agents:** dependency-updater, migration-helper

A note near the top of the file says these are common patterns. It tells the reader to design custom subagents based on the specific review and analysis needs of the codebase at hand.